A meal-kit company's support agent runs on a Claude API message thread and looks up delivery batches in the background. After an empty response from Claude, the developer needs to swap a "lookup started" result for the finished one and searches for a way to patch the earlier message.

No such patch is possible on a thread: a later request can't change an earlier message. This matters for async tool calls because some situations call for replacing a `tool_result` instead of adding one. One case is a final result that arrives when the last `user` message still holds the call's first running result and Claude's response was left out.

On a message thread, the application makes the replacement in its own copy of the conversation, keeping the job ID in the new result and leaving the message's other blocks alone. It then replays that edited conversation in a new thread.